**My test suite uploads a fixture PDF to Claude on every run and they're piling up. What goes in the teardown? (Python)**

Put `client.files.delete(...)` there and give it the file's ID. In a teardown, the ID is usually on the object that your upload returned. For leftovers from old runs, a literal ID string works the same way:

```python
# from an earlier client.files.upload(...) result
client.files.delete(uploaded.id)

# from a known ID
client.files.delete("file_011CNha8iCJcU1wXNR6q4V8w")
```

The fixtures accumulate because Files API files persist until they are deleted or reach an optional expiry set at upload. Deleting is free. Use Python SDK 0.124.0 or later with no beta header, as the Files API is out of beta. It isn't available on Amazon Bedrock or Google Vertex AI.